A new hire reads the company wiki carefully, then learns in her first meeting that the plan changed weeks ago and nobody updated the page. She wonders where the real state of things is recorded. Ali Haghani, co-founder of the Claude-based meeting platform Circleback, has an argument about this. In Anthropic's case study he said: "What people say in conversations represents the most current reality of what's happening in an organization—it's more up-to-date than anything written in documentation." That philosophy drives Circleback's long-term vision, which goes beyond individual meeting notes to organizational intelligence. The company's goal is to make Circleback the default source of truth for organizations.